A university admissions tool must check 700 course-equivalency forms. The developer's plan assigns one agent to each form and a second agent to review each result.

That plan is too large for a single run of dynamic workflows in Claude Managed Agents (beta). A run is a job of many agents following a workflow the session's agent writes, and it has a limit of 1,000 agents. A review of every item adds about one agent per item, so 700 forms would need around 1,400.

When a job with reviews could pass the limit, each agent should take several items. Since the agent builds the workflow from its system prompt, the developer says so there:

```text
In a run, give each agent five forms. Then have a second agent review each group of five and look for what the first one missed.
```

This brings the total to about 280 agents.